`examples/support-desk/example-run/plan/PLAN.md` is an example plan in Anthropic's GitHub repository single-agent-loop-kit. It comes from an audit dated 2026-10-08 of a sample support desk built for a made-up retailer, and it gives each subagent a verdict. Its worklist sets the order for collapsing those subagents into a single loop: "Merges first, then folds, then as-tool changes. Highest traffic first inside each group. One line per change." A merge combines subagents, a fold moves a subagent's work into the main agent, and an as-tool change has the main agent call a subagent as a tool.